For data extraction on the Claude API, structured outputs is the feature to use. It takes a JSON schema sent with the request and makes Claude's response follow it, so unstructured text becomes fields that code can read. Given an invoice containing the lines "Invoice #12345", "Customer: Acme Corp" and "Total: $500.00", a request can ask for the invoice number, the customer name and the total, each as its own field in JSON that matches the schema.